A concert-hall database needs seat count, stage width and loading-dock hours pulled from technical riders, each with the sentence it came from. The developer's system prompt ends with "Return only a JSON object, no other text." Calls succeed and the JSON looks right, but the source sentences are mostly missing.

With citations in the Claude API, a JSON-only instruction in a user or system prompt doesn't trigger an error, yet the response might carry few citations or none. Structured outputs don't solve it either, because they can't be used with citations.

The approach that fits is prompt-based. Keep `"citations": {"enabled": True}` (Python SDK) on the rider's `document` block, delete the JSON-only wording, and ask Claude to answer with one line per field. The application's own code then parses those lines into the structured record, with a citation available for each extracted value.